# Where Claude Code's requests go when a gateway is configured

An LLM gateway receives Claude Code's model requests and forwards them to a provider. Knowing which address each kind of request uses explains several rollout problems.

Model requests follow the base URL, usually `ANTHROPIC_BASE_URL`. For a gateway in front of Amazon Bedrock, Google Cloud's Agent Platform, Microsoft Foundry, or the Claude Platform on AWS, the address goes in `ANTHROPIC_BEDROCK_BASE_URL`, `ANTHROPIC_VERTEX_BASE_URL`, `ANTHROPIC_FOUNDRY_BASE_URL`, or `ANTHROPIC_AWS_BASE_URL`, along with that provider's variables. The first two providers also move Claude Code to their native request format.

A mistaken or unreachable `ANTHROPIC_BASE_URL` does not fail quickly. Claude Code retries with backoff and may print nothing for several minutes before it reports an error. The gateway log answers the question sooner, since the absence of any incoming request shows that the variable points somewhere else.

Model discovery is an optional request to the gateway. With `CLAUDE_CODE_ENABLE_GATEWAY_MODEL_DISCOVERY`, Claude Code calls the gateway's `/v1/models` at startup, and IDs in the reply that contain `claude` or `anthropic` join the `/model` picker. It suits gateways that serve that endpoint.

The fast mode availability check bypasses the gateway, going to `api.anthropic.com` directly whatever `ANTHROPIC_BASE_URL` says. The check can fail, be intercepted, or be skipped when there is no Anthropic credential, and `CLAUDE_CODE_SKIP_FAST_MODE_NETWORK_ERRORS` or `CLAUDE_CODE_SKIP_FAST_MODE_ORG_CHECK` brings fast mode back. An organization that uses fast mode needs one of them when its network blocks or intercepts direct requests to `api.anthropic.com`. It also needs one when developers rely on `ANTHROPIC_AUTH_TOKEN` alone, or on a gateway-issued key supplied through `ANTHROPIC_API_KEY` or an `apiKeyHelper`.